**Q: Weird bug: the same person signed in with Claude through two of our OAuth apps and we ended up with two accounts. Isn't `sub` supposed to be global?**

It isn't. With signing in with Claude (in beta), each OAuth app receives a different user identifier, the `sub` value, for the same person. When someone signs in through app A and then through app B, your system sees two distinct identifiers, which can lead to two accounts.

Keep sign-in on one production app for the life of your integration. If the second app exists because your product and your connector use different redirect URIs, register both URIs on a single app: add the other one on its **Settings** tab in the Claude Console.